**If I add a Claude Tag allow entry with just `hosts` and skip `methods`, do writes to that host keep working?**

Possibly not. An allow entry defaults to `GET`, `HEAD` and `OPTIONS`. A `POST` that only the environment had been allowing is then refused, unless another allow entry or a Bundle credential matches it. To keep it working, list `POST`. An update replaces the stored list, so send all the methods. With the Python SDK and the beta Claude Tag API (Claude Enterprise only):

```python
client = anthropic.Anthropic()

domain = client.beta.organization.claude_tag.bundles.domains.update(
    "apr_01Tk7mWb4XcQ9dF2yLs8Vn3e",
    bundle_id="capp_011CZkZjLP1cWxj5EtMmdgbq",
    match={"methods": ["GET", "HEAD", "OPTIONS", "POST"]},
)
```

Sending `None` for `methods` matches every method.